A theater's ticketing site has a helper that builds every Claude client, and its developer planned to add an argument so that each client would be told where to send its tracing data. The site is written in C# and uses the Anthropic SDK.

That argument has nowhere to go, because the C# SDK has no tracer-provider option. A tracer provider is the OpenTelemetry object that collects spans (records of single operations) from named sources. The provider subscribes by name, and the client is created without any reference to it:

```csharp
using var tracerProvider = Sdk.CreateTracerProviderBuilder()
    .AddSource("com.anthropic.sdk.csharp*")
    .AddConsoleExporter()
    .Build();

AnthropicClient client = new();
```

The SDK's spans go to every tracer provider that adds `com.anthropic.sdk.csharp*` with `AddSource`. If the ticketing site builds a second provider with that same source, both providers receive them.